**We self-host Claude Managed Agents. If an agent misbehaves, is there a quick way to halt it without interrupting each session by hand?**

Pause the agent. Self-hosted Claude Managed Agents gained this on December 9, 2026, and it takes a single request. That request has two effects: it interrupts the agent's running sessions, and it refuses new work until you unpause the agent.

Be aware of the limit before you rely on it as a full stop. Some work can continue during a pause, so a paused agent isn't guaranteed to be completely idle. When you want the agent to accept work again, unpause it.